`id` is the only read-only attribute of `anthropic_workspace_member`, the Anthropic Terraform provider's resource for a user's membership in a Workspace. Its type is String, and its value is the ID of the User. Being read-only, `id` is not written in the configuration. The resource block sets only the required arguments `user_id`, `workspace_id` and `workspace_role`, as this example shows.

```terraform
resource "anthropic_workspace_member" "example_workspace_member" {
  workspace_id   = anthropic_workspace.example_workspace.id
  user_id        = "user_01WxYzAbCdEfGhJkMnPqRsTu"
  workspace_role = "workspace_admin"
}
```